**`WaitTool20261101` and `ToolResultBlockParamStatus` in the Claude C# SDK**

`WaitTool20261101` is the C# type for the wait tool of async tools, the Messages API feature that lets an application answer a slow tool call now and finish it later. It goes in a `List<ToolUnion>`. `ToolResultBlockParamStatus.Running` is the value assigned to `Status` on a `ToolResultBlockParam` when the call is still in progress. `MaxRetries` on `AnthropicClient` sets the retry count, here 10.

```csharp
AnthropicClient client = new() { MaxRetries = 10 };
// element of a List<ToolUnion>
new WaitTool20261101 { MaxWaitSeconds = 600 }
// property of a ToolResultBlockParam
Status = ToolResultBlockParamStatus.Running
```